**How to choose scopes for a Zoom Mail settings and threads tool**

These steps use the granular scopes reference in the partner-built Zoom plugin from Anthropic's knowledge-work-plugins repository, which lists the OAuth scopes (permission strings) for each Zoom API endpoint. Every scope below is shown in its base form, and the reference gives each one an `:admin` variant as well.

**Step 1: cover thread handling.** A screen that shows threads from the mailbox calls for `email:read:list_threads`, and opening one thread calls for `email:read:thread`. Add `email:write:thread` if the tool updates threads. Moving a thread into the TRASH folder is `email:write:trash_thread`, moving it out again is `email:write:untrash_thread`, and deleting it is `email:delete:thread`.

**Step 2: cover email filters.** The reference lists four filter endpoints:

| Task | Scope |
|---|---|
| List filters | `email:read:list_setting_filters` |
| Get one filter | `email:read:setting_filter` |
| Create a filter | `email:write:setting_filter` |
| Delete a filter | `email:delete:setting_filter` |

**Step 3: cover delegate access.** To show who the delegates on a mailbox are, use `email:read:list_setting_delegates`, and to retrieve a specified delegate, use `email:read:setting_delegate`. Granting new delegate access maps to `email:write:setting_delegate`, while revoking existing access maps to `email:delete:setting_delegate`.

**Step 4: check singular against plural.** In all three groups, the list endpoint has its own scope with a `list_` prefix and a plural name, separate from the scope that gets a single item. A tool that both lists and opens filters therefore touches two read scopes.